# Decision guide: handling a row with an automatic raise

This guide applies to rows from `anthropic_effective_spend_limits`, a data source in the Anthropic Terraform provider, when the row's `auto_raise` attribute has a value. An automatic raise is a per-user spend limit set by the automatic approval of an increase request.

**If you need to trace where the raise came from,** read `auto_raise.spend_limit_increase_request_id`. It holds the tagged ID (`slir_...`) of the spend-limit increase request whose automatic approval set the limit.

**If you need to know when the raise ends,** read `auto_raise.expires_at`. This RFC 3339 datetime falls at the start of the limit's next period.

**If `expires_at` is already in the past,** do not conclude that the higher limit is gone. The raised amount stays on the limit until Anthropic reverts it, which happens some time later.

**If you need the member's position after the revert,** check which variant of `auto_raise.reverts_to` is present:

- With `amount`, the revert restores the member's earlier per-user limit. The variant's `amount` field gives that pre-raise figure as a non-negative integer decimal string in the minor unit of the limit's `currency`.
- With `inherited`, the revert removes this limit and an inherited one applies again.

**If you need to turn any figure into money,** look at the row's `currency`. It is the ISO 4217 code of the organization's billing currency and the unit for both the row's `amount` and its `period_to_date_spend`. For USD the minor unit is the cent.